A podcast transcription service enrolled last week for records of Anthropic staff viewing its content. The developer building the monthly report wants to backdate it to cover show notes generated earlier, and one event about an older request makes him think the history is complete.

One such event does not prove that. Access Transparency is not guaranteed to be retroactive. It covers human access to content written to the Claude API on or after the organization's enrollment date, recorded as `anthropic_access` events in the Compliance API Activity Feed. Events for access to content written before enrollment might still appear, which explains the one he saw, but Anthropic does not guarantee them.

His report should treat the enablement date as the start of reliable coverage, bearing in mind a possible delay of up to 2 hours after enabling. Entries about earlier content are best marked as possibly incomplete.